# Keeping a Claude Code turn from stopping at a permission prompt

A tool call in Claude Code can end up waiting on a permission prompt until someone answers it. To have that call denied so the turn keeps going, use the `permissions.denyInsteadOfPrompting` setting. Claude Code 2.1.319 (November 6, 2026) introduced it, and it takes effect for teammates and subagents as well as in terminal sessions. The call that would have prompted is refused, not approved.